A finished analysis waiting when the safety manager arrives depends on reviewing worksite events around the clock and sorting them as they occur. Critical detections get attention right away, and everything else waits in a queue for the morning. Anthropic's case study describes this as how Presien's /loop, a platform built with Claude for construction and mining sites, operates.